The held-away alts check in the `/pre-meeting` skill of Anthropic's Claude for Financial Advisors plugin is a lightweight read of a connected alternative investment platform, such as CAIS, iCapital or Addepar. When it finds positions, the client review prep doc gets a single line cited to that platform. The line states how many positions there are, the platform's own total with its as-of dates where the platform gave one, and upcoming capital calls as the read returned them. Claude is told never to sum a total from the rows. Lockups and performance stay off the line, which points to `/alts-brief` for detail.